**Q: We tuned how hard our old model thinks. Can we carry the same setting over to Claude Sonnet 5.6, or where should we begin?**

Test it again, because a given effort level might not produce the same amount of thinking on Claude Sonnet 5.6 as on other models. Run your own tasks at several levels and compare quality and cost.

The Messages API setting is `output_config.effort`, written `outputConfig.effort` in the Java and PHP SDKs and `OutputConfig.Effort` in C# and Go. Begin at `medium`, which is the default:

```json
{
  "output_config": { "effort": "medium" }
}
```

If your code used to run without thinking, begin at `low`, since thinking can't be disabled on Claude Sonnet 5.6.